A `for await` loop over the streaming beta tool runner in the Claude TypeScript SDK (`client.beta.messages.toolRunner` with `stream: true`) rejects if a tool input arrives as JSON the SDK cannot parse at all. Recovery means issuing that turn again without re-running completed tool calls. Catch the rejection, let API errors propagate, and give up after a set number of failures in a row. Otherwise start a fresh runner from `runner.params`, to which the failed turn was never appended.

```typescript
// in the catch block around the loop; attempt counts consecutive failures
if (err instanceof Anthropic.APIError || attempt >= 2) {
  throw err;
}
runner = client.beta.messages.toolRunner({ ...runner.params });
```